**We rely on threshold-based compaction and tool result clearing in a long-running agent. Is there any interaction with strict tools that we should know about?**

There is one, and it appears when a strict call goes wrong. Strict tool use in the Claude API means setting `strict: true` on a tool definition so that its inputs follow the `input_schema`. If a strict call doesn't match that schema, or names a client tool absent from the request, the rest of the request can change. Both compaction at a token threshold and tool result clearing might not run again before your next request. Your agent therefore shouldn't assume that either one keeps firing through the remainder of a request in which a mismatched call occurred.